**Q: How does Claude know when to use a skill I made? And how can I tell it did?**

Mentioning a task related to the skill's name or purpose is enough for Claude to recognize and load it. A skill is a saved package of your approach to one kind of work.

Suppose you created a QBR skill for quarterly business reviews. When you ask Claude for a quarterly business review, it loads that skill, and you'll see "Reading QBR skill" in Claude's thinking. Claude then applies your brand guidelines and preferred structure, so the deck matches your standards from the start. For Skills to work, Code execution and file creation must be turned on.